Before relying on a corporate spending dataset in a memo, an analyst at a think tank wants to know who else uses it and whether it has appeared in the press.

For Ramp Data, the plugin's listing in the Claude marketplace gives an answer. It says that Ramp Data is used by five groups: founders, procurement leads, researchers, investors, and policy analysts. It also says the data "is cited by leading publications like NYT, WSJ, Bloomberg, and more." Policy analysts and researchers, the groups closest to his own work, both appear on that list. These statements are the listing's own claims, so in his memo the analyst attributes them to the Ramp Data listing. Claude users access the data itself through the Ramp Data MCP.